**Q: I use Gradle, so Maven Central isn't where I'd check the latest Claude Java SDK release, is it?**

It is. Maven Central is where you find the current version of the Anthropic Java SDK, whichever build tool you use. Look for the artifact `com.anthropic/anthropic-java`, at https://central.sonatype.com/artifact/com.anthropic/anthropic-java. The Gradle build in the Claude API quickstart lists `mavenCentral()` as its repository.

Both of the quickstart's build files pin the same number, 3.27.0. In `build.gradle.kts` it ends the dependency string:

```kotlin
implementation("com.anthropic:anthropic-java:3.27.0")
```

In `pom.xml` it has its own element:

```xml
<dependency>
  <groupId>com.anthropic</groupId>
  <artifactId>anthropic-java</artifactId>
  <version>3.27.0</version>
</dependency>
```

Compare that pin with the version on Maven Central when you write your build file.